**Troubleshooting the User profiles page for linked billing (Claude Platform OAuth, beta)**

The User profiles page in the Claude Console, at platform.claude.com/customers/user-profiles, lists each user profile, the record you create for a customer in order to link them. Its columns are **Requests**, **Tokens** and **Your spend**, covering the last 28 days.

**Requests and Tokens rise, but Your spend stays flat.** This is expected when the customer pays for the requests. Such a request counts toward **Requests** and **Tokens** and contributes nothing to **Your spend**, which measures only your own cost for the profile's requests.

**Your spend doesn't reflect credits.** The figure is your cost before Anthropic applies any credits.

**The customer's payments are nowhere on the page.** The page shows neither what the customer paid nor the customer's rates.

**A recent request is missing.** Figures refresh about once an hour, and a request can take a few hours to show up. They are also not the tool for cutting off a customer at an amount you pick. The customer's own spend caps stop their usage.

**You need a period other than 28 days.** Click the profile to view its usage over the last 7, 28 or 90 days.

**A colleague sees no Linked, Unlinked or Not linked label.** Those statuses, along with **Unlink**, are visible only to members who hold the Admin role.

**You want the customers of one app.** That app's **Overview** tab also lists its linked customers.